Every morning a project coordinator copies open tasks into a summary for her team, and she would like a small helper to do it, though she cannot program one. Replit created a meta-agent for this kind of need: an agent that builds other AI agents and automations from natural-language descriptions. According to Anthropic's Replit case study, some users of Replit's Claude-powered Agent 4 describe a workflow in plain English and watch it produce, for example, a Slack bot that queries GitHub or a daily digest pulling tasks from Linear. The coordinator's request resembles the second example. Replit's users reach beyond traditional developers in other ways too, with marketing teams building custom analytics dashboards and sales operations teams creating CRM integrations.